**Q: Code review question. A PR turns on fast mode for Claude Opus 5.5 with one field and no beta header, on Claude Models on Google Cloud (Anthropic managed). Is something missing?**

Nothing is missing, and you can approve that part. On this Anthropic-operated platform, Claude Opus 5.5 runs in fast mode when a plain Messages request includes:

```json
"speed": "fast"
```

The `fast-mode-2026-02-01` beta flag is left out. You may remember that flag from Claude Opus 5, whose fast mode is a research preview on the first-party Claude API and uses it in Messages API requests. Claude Opus 5 has no fast mode on Claude Models on Google Cloud (Anthropic managed). Do confirm that the field goes out only for a model that supports it, because Claude Opus 4.6 returns a 400 for `speed: "fast"` here.